**My habit with any failed MCP tunnel setup is to request a fresh setup token and rerun. When is that a waste of time?**

Two cases stand out for Claude Enterprise MCP tunnels. On a 503, keep the token you have and run setup again later with it.

The other is a 403 whose message is neither `Permission denied` nor `Tunnel management API is not enabled`. A new token doesn't help there, so check each restriction that your organization uses. For the IP allowlist and Tenant Restrictions, apply the fixes given for `HTTP 403 Forbidden`.

Read the 403's message before you act: `Permission denied` does call for running setup with a new token, and `Tunnel management API is not enabled` means contacting your Anthropic account team.